A tool's audit log attributes Claude Tag's actions to Claude by name when the credential in use belongs to Claude's own account. To get that, the credential is generated while signed in as Claude rather than as a person. The type to generate comes from the tool's connection guide and is most often an API key or personal access token. When connecting tools to Claude Tag (Claude in Slack), this step is called **Create an API key in Claude's account**.